A marketplace translates product listings with the Claude API, and the developer's list of speed options has outgrown trial by hand: two candidate models, several effort settings, caching, trimmed input and a stricter output shape.

When many latency levers compete, or when model and effort are in play, a search over configurations is the approach to consider. Model and effort are swept together on the eval, the project's quality test, because a faster model isn't automatically a faster task, and moving to another model is a migration.

A search also changes how credit is assigned. The contribution of each kept change is how the result moves when that one change alone is removed. For the trimmed input, that means comparing the chosen configuration with and without the trim. No billed run is made merely to fill in the report.